DNS Rebinding Protection is one of the security topics in the MCP Server Best Practices reference of Anthropic's mcp-builder skill (`anthropics/skills` repository). Its advice applies to MCP servers that use the streamable HTTP transport, which is bidirectional communication over HTTP, and that run locally. For such servers the reference recommends three measures: enable DNS rebinding protection, validate the `Origin` header on all incoming connections, and bind to `127.0.0.1` rather than `0.0.0.0`.